When Claude Code can't verify the TLS certificate presented to it, the text you see depends on when the failure happens. In the startup connectivity check or during `/login`, the message starts this way:

```text
SSL certificate error (UNABLE_TO_GET_ISSUER_CERT_LOCALLY). The certificate isn't trusted. ...
```

Otherwise it opens like one of the lines below and continues with what needs fixing:

```text
Unable to connect to API: SSL certificate verification failed (UNABLE_TO_GET_ISSUER_CERT_LOCALLY). The certificate isn't trusted. ...
Unable to connect to API: SSL certificate verification failed (SELF_SIGNED_CERT_IN_CHAIN). The certificate isn't trusted. ...
```

Both forms describe one problem, an SSL certificate error.